Between shifts as a paralegal, evening student Ingrid gets only short stretches of study time. She needs a schedule that spans months, and she wants her quick bursts of practice to feed back into it.

The law-student plugin in Anthropic's Claude for Legal repository meets this with a single skill, study-plan, which backs two commands:

```
/law-student:study-plan
/law-student:session
```

Running `/law-student:study-plan` builds a long-term study plan or updates one that already exists. Running `/law-student:session` starts a focused N-question session, meaning a set number of questions, and updates the plan.

Ingrid can build the plan with the first command and use the second whenever she has a free stretch. Although the second command is named `session`, the skill listed behind it is study-plan, the same one the first command uses.